**Picking a flag by how the proxy token is produced**

How you produce an egress proxy token decides which flag a Claude Code self-hosted runner (v2.1.238 or later; public beta on Team and Enterprise plans) should get. When a separate process keeps rewriting the token in a file, the runner can take that file's trimmed contents as the `Proxy-Authorization` value:

```
--proxy-authorization-file <path>
```

When the token is generated on demand, the runner can run a shell command and use its trimmed standard output, such as `Bearer <token>`:

```
--proxy-authorization-command <command>
```